`ant messages create` sends a message to Claude from the `ant` CLI, and it reaches an Amazon Bedrock (`bedrock-runtime`) global endpoint with two inputs. The `ANTHROPIC_BEDROCK_REGION` environment variable supplies the AWS region, and `--model` takes an ID beginning with `global.`, the prefix for dynamic routing.

```bash
ANTHROPIC_BEDROCK_REGION=us-west-2 ant messages create \
  --model global.anthropic.claude-opus-5-6 \
  --max-tokens 1024 \
  --message '{role: user, content: "Hello, world"}'
```

The `--max-tokens` flag sets the token limit, and `--message` holds the role and content. Some Claude models on Bedrock need an earlier API version when called this way.